# Worked example: one developer, two groups, two policy modes

A developer belongs to two identity provider groups, `no-web` and `opus-users`, and signs in to Claude Code through a Claude apps gateway whose `gateway.yaml` contains these managed policies:

```yaml
managed:
  policy_mode: layered
  policies:
    - match: { groups: [no-web] }
      cli:
        permissions: { deny: ["WebFetch"] }
    - match: { groups: [opus-users] }
      cli:
        availableModels: [opus, sonnet]
    - match: {}
      cli:
        availableModels: [sonnet]
        enforceAvailableModels: true
```

**Without the `policy_mode` line.** The gateway runs in its default mode, `first_match`. It stops at `no-web` and merges that policy onto the `match: {}` catch-all, which matches every authenticated user. The `opus-users` policy never applies, so the developer's model list is `sonnet` alone.

**With `policy_mode: layered`.** Every matching policy applies, down to the first `match: {}` policy, and each is merged onto those listed below it. This mode requires Claude Code v2.1.316 or later on every gateway replica. The keys resolve as follows:

1. `availableModels` is an allow-list. Allow-lists, single values and blocks such as `sandbox` come whole from the first-listed matching policy that sets them. Here that is `opus-users`, which gives `opus` and `sonnet`.
2. `enforceAvailableModels` is a single value that only the catch-all sets, so it is `true`.
3. `permissions.deny` is a deny-list. Deny-lists and hook arrays accumulate across all matching policies, so `WebFetch` stays denied. A deny rule added to `opus-users` would apply to this developer as well.

| Setting | `first_match` | `layered` |
| - | - | - |
| `availableModels` | `sonnet` | `opus`, `sonnet` |
| `enforceAvailableModels` | `true` | `true` |
| `permissions.deny` | `WebFetch` | `WebFetch` |

Order still decides the model list. If `no-web` set its own `availableModels`, that list would win outright, because two groups' model lists are not combined.